Claude kept stopping partway through tasks for Aisha, a front-end developer who had just joined a team with its own automatic checks wired into Claude Code. She scrolled back through the conversation looking for a cause, but the lines about failed checks were grey and easy to miss among the other output.

Those checks are hooks, and the place to look is the Claude Code transcript. Version 2.1.326 (November 16, 2026) improved how hook failures, blocks and timeouts appear there. Failures became red instead of grey, a hook that stops Claude was given yellow, and the reason was placed under them.

On that version Aisha can scan by color. A red line marks a hook that failed, a yellow line marks a hook that stopped Claude, and the text beneath explains why. If her failures still appear grey, `claude --version` tells her which version is installed.